**Does Claude Code need a special provisioning process in Claude Enterprise? And am I, as the admin, the one who decides what repos and commands it can touch?**

The grant itself is ordinary. You turn Claude Code on for the organization, then attach it to the roles of the groups that use it, as with Claude chat or Claude Cowork. What differs is that Claude Code runs inside your engineering environment, so it also carries a boundary configuration the other surfaces (places where members use Claude) don't have. Those boundaries live in Claude Code's managed settings and determine which files, commands and network destinations it can reach for each group. They are usually written by the platform or engineering lead who knows each team's repositories. You choose the groups, and that lead configures the reach.